While debugging, a support engineer wants to find a user's conversation in the Anthropic Console by the title the user sees in the app, and asks when the conversation is actually created on the server. In the assistant-ui quickstart for Claude Managed Agents, part of Anthropic's claude-quickstarts repository, each conversation is one server-side session.

A new chat calls `sessions.create()` from the `initialize()` method of the sidebar's adapter (`lib/managed-agents/session-list-adapter.ts`). assistant-ui invokes `initialize()` on the first message, so that is the moment the session comes into being. That first message then retitles the session server-side. Because the title is set on the session itself, the app's sidebar and the Anthropic Console show the same name, and the engineer can look for the title the user reports.